A developer looking at rail connectors for Claude wants the exact names of the tools that deal with trains, stations and schedules in India. The RailCore connector, which answers Indian Railways questions with live and timetable data, lists these among its tools:

```
find_train
find_station
find_trains_between
stations_near
get_live_train_status
get_station_board
get_train_schedule
get_coach_position
food_at_halts
accessibility_help
rush_signal
```

RailCore lets a user ask where a train is now, what leaves a station in the next few hours, and what runs between two places on a date. It also gives timetables, food halts, nearby stations, coach stopping positions, the location of accessible coaches, and how busy trains look around a date. Live positions can lag by a few minutes.